**Pausing and resuming screen sharing with the Zoom Cobrowse SDK**

Screen sharing can be paused and then resumed in the Zoom Cobrowse SDK, with a separate method for each action. Neither call is preceded by `await` in the examples given by the Zoom plugin's Cobrowse SDK API reference, which lives in Anthropic's `knowledge-work-plugins` repository. On an initialized SDK object named `cobrowse`, the calls look like this:

```javascript
cobrowse.pause();
cobrowse.resume();
```

The pausing method is `pause()`, and the one that resumes sharing is `resume()`.